A Claude Code effort level that is too low for the task will likely cause the model to stop early and hand back unfinished work. Effort is the setting for how many resources the model spends, so an early stop signals that the request was more complex than the effort allowed for. The developer then has to work out where the model left off and prompt it again, and the total can exceed what the correct level would have cost.